Which figure decides whether turning on streaming, or adjusting what streams during the model's thinking, helped a Claude API application? These changes mainly affect how long a wait feels, so the figure that counts most is the moment the person waiting first has something in front of them: the time until the user first sees anything. A developer should log time to first text and time to finish as well, ranked below it, and read all three together.